An insurance brokerage already has an agent in which Claude operates an installed quoting program. Now it wants a second agent that works through carriers' websites, and the developer wonders whether the caching setup must be worked out from scratch.

It carries over. The first agent relies on the Claude API's computer use toolset and the second on browser use, and the two share identical prompt caching considerations.

First, the marker `"cache_control": { "type": "ephemeral" }` belongs on the toolset entry in `tools`, and the breakpoint falls after the toolset's definition. Neither toolset accepts it within a member's `configs` entry, since the members load as one definition.

Second, screenshots matter. The cache is layered `tools` → `system` → `messages`, and for either toolset, whether screenshots are present affects the messages cache. The developer can copy the marker placement from the desktop agent and expect the same screenshot effect.